Sourced and Screen are the first two stages in the `recruiting-pipeline` skill of Anthropic's HR plugin (repository anthropics/knowledge-work-plugins). Sourced describes a candidate who has been identified and reached out to, and the key action attached to it is personalized outreach. Screen is a phone or video screen, and the key action there is to evaluate basic fit. Four more stages follow these two: Interview, Debrief, Offer and Accepted.